**Continuing a spawned agent in Claude Code after `resume` went away**

*My notes say to pass `resume` to Claude Code's Agent tool to pick up an agent that was started earlier. Is that still the way to do it?*

Those notes predate Claude Code 2.1.77 (March 17, 2026). In that release the Agent tool stopped accepting a `resume` parameter. The replacement for continuing a previously spawned agent is `SendMessage`, addressed to the agent's ID:

```
SendMessage({to: agentId})
```

A related change in 2.1.77 covers agents that have already stopped. `SendMessage` used to return an error for them, and from that version it auto-resumes a stopped agent in the background instead. Update any instructions that still mention `resume` on the Agent tool.